**Worked example: from trying Claude Opus 5.6 in the app to calling it from code**

Priya has been using Claude Opus 5.6 on claude.ai to analyze screenshots of dashboards, and she now wants to build a tool on the Claude API.

She begins with what shaped her experience in the app. Anthropic publishes the system prompt (the standing instructions given to the model) that Claude Opus 5.6 uses on claude.ai and the Claude apps. Priya finds it under system prompts in the Claude Platform release notes and reads it before drafting her own instructions.

Next comes the model decision, which balances three things: capabilities, speed, and cost. Claude Opus 5.6 accepts text and images, returns text, and counts vision-heavy workflows among its typical uses. Its comparative latency is moderate, at $4 input and $20 output per million tokens. Claude Haiku 5.5 is the fastest in the lineup, from $0.10 and $0.50, while Claude Fable 5.2 costs $8 and $40 with moderate latency. Priya keeps `claude-opus-5-6`, the model to start with for most workloads.

Her manager asks how the model was evaluated for safety. She forwards the Claude Opus 5.6 system card from anthropic.com, the document that sets out safety evaluations and deployment decisions.

Finally, she looks at request code borrowed from an older project. It prefills the first words of the model's reply, forces a tool call, and sets sampling parameters, which steer token selection. Each of those is a setting that can make a Claude Opus 5.6 request return a 400 error, so Priya flags all three for review before her first run.